Organization settings on the Enterprise plan give owners several controls over the Claude desktop app that need no device management (MDM) tool. From there, an owner can control auto-updates, workspace folders, local MCP servers and desktop extensions, and can block other accounts. These controls are relevant to the new unified Claude experience (Chat and Cowork unified), where members can link their computers through the desktop app.